Simulating ten thousand dice rolls, multiplying two 30-digit numbers and plotting monthly totals from a data file have something in common: each benefits from real computation or file handling. Requests of this sort, along with multi-step or precision-sensitive math and algorithm execution, prompt a supported model like `claude-opus-5-6` to run code when the request gives it a way to do so. In the Claude API, that way is the code execution tool, and Claude's answer comes with whatever charts, calculations or analysis the run produced.